`github.com/anthropics/anthropic-sdk-go/v2/aws` is the Go import path for Claude Platform on AWS, the Anthropic-operated access to Claude through AWS infrastructure. Fetch the SDK module first:

```
go get github.com/anthropics/anthropic-sdk-go/v2
```

Then import the path under the alias `anthropicaws`:

```go
import anthropicaws "github.com/anthropics/anthropic-sdk-go/v2/aws"
```

and construct the client from a context and a config value:

```go
anthropicaws.NewClient(ctx, anthropicaws.ClientConfig{})
```

The service needs a region (`AWS_REGION`) and a workspace ID (`ANTHROPIC_AWS_WORKSPACE_ID`), with no default for either.